Ingrid leads a team whose rule is that nothing is finished until the typecheck passes. She wrote that in her prompts, yet a prompt leaves the decision to the model, and she wants it applied by the tool.

A `Stop` hook in Claude Code runs her script whenever Claude tries to end its turn. When the script exits with code 2, Claude is sent back to work. In `.claude/settings.json`:

```json
{
  "hooks": {
    "Stop": [
      {
        "hooks": [
          { "type": "command", "command": "pnpm tsc --noEmit 1>&2 || exit 2" }
        ]
      }
    ]
  }
}
```

Claude Code itself, the harness around the model, enforces this. There are exceptions. One is the block limit: after eight consecutive blocked stops with no tool call between them, Claude Code overrides the next block and ends the turn. Another is structured output that matches the user's schema.